**Decision guide: a telemetry destination is disabled**

This guide covers the `anthropic_telemetry_destination` resource in the public beta Anthropic Terraform provider. The resource represents an OpenTelemetry destination, an OTLP/HTTP endpoint that receives spans from the workspaces it covers.

*Is the destination missing from Terraform?* An existing destination can be imported by passing a resource address and the destination ID to the `terraform import` command. In this example the resource is named `example_telemetry_destination`, and `<destination_id>` stands for the real ID:

```shell
terraform import anthropic_telemetry_destination.example_telemetry_destination '<destination_id>'
```

*Who disabled it?* Look at `state.disabled.reason`. This read-only attribute distinguishes a destination that a caller disabled from one that the API disabled, and in the second case it gives the cause. Its nested attributes, all four read-only, are:

- `caller`
- `invalid_address`
- `redirect`
- `sustained_failure`

*What did the last failed delivery report?* The `delivery_health.traces.last_error` string describes the most recent failure, with messages such as `invalid address`, `redirect (status 301)` or `timeout`. The message `invalid address` is used both for a hostname that doesn't exist and for an address that isn't publicly routable. A later successful delivery does not clear `last_error`, so compare `last_success_at` with `last_error_at`.

*How should it be enabled again?* Terraform does not change `state`. After the API disables a destination, use the Console or the API to enable it again. Running `terraform apply -replace` also results in an enabled destination, but it deletes the old destination first, and export stops if the API refuses the new one. A replacement also fails while an archived workspace is still in the configuration's `workspace_ids` list.